**Adding a dataset site halfway through an analysis**

Midway through a session, an ecologist asks her data analysis agent to read `data.example.com`. The app adds that site to the session's permitted pages, and the update fails with a 400 although the hostname is valid.

The session runs in a Claude Managed Agents cloud environment with `limited` networking. There, session create and session update also check an enabled web tool's `allowed_domains` against the environment's `allowed_hosts`, and every entry must be within it. The two lists match differently: a tool entry covers its subdomains, while an `allowed_hosts` entry matches one exact host unless it starts with `*.`. An `allowed_hosts` of `["example.com"]` therefore excludes `data.example.com`, whereas `["data.example.com"]` or `["*.example.com"]` includes it.

Either add the host to `allowed_hosts` or remove the entry from `allowed_domains`. Self-hosted environments and `unrestricted` networking do not limit `web_search` or `web_fetch`.